`small-business/skills/smb-onboard/reference/examples/happy-path.md` is a reference file in Anthropic's knowledge-work-plugins repository on GitHub. It belongs to smb-onboard, the setup skill of the Small Business plugin. The file holds example transcripts of a first session between Claude and made-up small business owners, such as a hardware store operator named Maria, along with checklists of pass criteria that describe what a correct onboarding run includes.